About once a day, a recruiting platform's import job crashes. It asks Claude to turn job ads into JSON with a title, location, and contract type, but a prompt instruction alone doesn't guarantee the format, so the developer has piled up cleanup code and retries.

Structured outputs solve this by giving guaranteed, schema-validated JSON output from Claude. A schema is a description of the fields and types that the JSON must have, and the Messages API request sets the format through `output_config.format`. An `enum` in the schema limits a value such as contract type to fixed options, apart from capitalization on Claude 5.5 and earlier models.

One combination fails. On Claude 4.5 and earlier models, a request that sets `output_config.format` and also ends with a prefill (an `assistant` message placed last in `messages`) returns a 400 error, so the request should end with a `user` message.